**An "Advice" block showed up when I validated my Claude Code plugin marketplace. Will it break my build?**

It won't. Advice in `claude plugin validate` output is neither an error nor a warning, and it doesn't change the verdict. The block, which requires Claude Code v2.1.295 or later, means a plugin's README has no line that installs the plugin from a marketplace, and it gives you a line to add.

Validating the `acme-tools` marketplace's directory, for example, suggests this line for its `deploy-helper` plugin and still prints `Validation passed`:

```text
/plugin install deploy-helper --marketplace acme/tools
```

That install line works in one step on Claude Code 2.1.275 or later.